The reserved name rule in Claude Managed Agents (beta) applies once an agent has an enabled advisor, the model that its primary thread consults mid-turn for strategic guidance. From then on `anthropic.advisor` belongs to the advisor, whose consultation threads the platform spawns under that name. Listing an agent literally named `anthropic.advisor` alongside the enabled advisor is rejected with a 400, so such an agent needs a different name.